**Briefing: security and compliance in League's Claude rollout**

*The company.* League is a medium-sized healthcare company in North America. It builds the consumer health experiences that health plans and providers put in front of their members. For almost 12 years it has worked for organizations that answer to regulators, producing benefits navigation, care programs and member apps that run on protected health information.

*The starting position.* According to Anthropic's case study on League, the compliance bar for any new tool was high enough to keep AI adoption cautious, even after employees had access to AI assistants. Security reviews were backed up about three weeks. Signy Roland, AVP of AI Transformation, described the gains of that period as "tiny little pockets of efficiency" that fell short of transformation.

*Access and controls.* Access to Claude came quickly: the Claude Enterprise agreement was signed on a Friday and the entire company was live on Monday. Building the security foundation was slower. "We're a company that's been around for almost 12 years, and it took us less than a quarter to stand up all of the security things we needed to become AI-native," Roland said. Patient data sits in a separate environment to which Claude has no access, and League strictly limited what agents could do as the controls went in.

*Effect on security work.* The case study reports that a Claude skill finishes a vendor security risk assessment in 15 minutes, a task that used to take multiple weeks. Of the last 53 assessments, 49 were validated as safe by Claude and then signed off by a human. The security team's response times dropped from more than 3 weeks to a few hours.